**Finding which document supports a claim**

With three documents in one Claude Messages API request, a page number or character range alone does not say where a cited passage lives. Each citation therefore also names its document and gives that document's number, counted from 0. A response might use 0 for "Example Document", 1 for "PDF Document" and 2 for "Custom Content Document". Whether the citation points to plain text, a PDF or custom content, the number is in `document_index` and the name is in `document_title`.